**Does Claude's full-file request for Microsoft 365 apply to you? A checklist**

Anthropic announced in its Claude changelog, under the heading "Request full Microsoft 365 files," that Claude can ask for a whole file from Microsoft 365 and is no longer limited to the file's text. The questions below follow the conditions in that announcement.

1. **Which plan are you on?** Anthropic described the feature as rolling out on Pro, Max, and Ultra plans. If your plan is Team or Enterprise, the rollout is to eligible organizations.

2. **Are you using the Microsoft 365 connector?** The rollout comes through this connector, and it is the connector that Claude asks for the file.

3. **Can your Claude app save files?** The announcement covers only Claude apps that can save files. In those apps, Claude can request the full file from the connector instead of only its extracted text.

If all three answers fit, the remaining point to understand is which version of the file Claude uses. After requesting the full file, Claude works from a copy saved in the session.

As an example, take a Max subscriber who uses the Microsoft 365 connector in a Claude app that can save files. That person matches the plan, connector, and app conditions. Once the rollout reaches the account, Claude can ask for a file in full and then work from the copy kept in the session.